A ski-wax recommendation bot built on Claude scored higher in round three than in round two. Asked what the bot now does differently, its developer has no answer.

Eval hill-climbing (`/claude-api hillclimb`) expects every delta, the score difference between rounds, to be tied to a mechanism. Two kinds of evidence serve. One is a shift in how often the tuned mechanism engaged, for example the bot's snow-conditions tool being called in more cases. The other is specific flips in the traces, where particular cases went from fail to pass for a visible reason. A movement with no behavior behind it is as likely noise or a measurement artifact as a real improvement. The developer therefore looks through the train traces for such a behavior, and distrusts the round-three gain if none turns up.